When Wingspan tools in Claude report nothing at all, or one of them comes back with a permission error or an authentication error, the situation calls for a diagnosis of the connection and its permissions. The Wingspan plugin for Claude includes a component for working out these problems, and its name is troubleshooting-connection.